`GET /v1/organizations/external_storage` is the Claude Admin API endpoint that lists a customer's registered buckets. It applies to Enterprise Frontier Safeguards (EFS) setups that use a customer-held bucket, meaning storage that belongs to your customer and not to you. In the Admin API these buckets go by the name External Storage, which is why the path ends in `external_storage`. The call must be authenticated with a credential.